To avoid reasoning about the same brand knowledge again for every website visitor, Netomi has models work through much of a brand's complexity ahead of time, a technique it calls primed reasoning. What those models conclude is stored in the digital world model, Netomi's structured graph of the brand. Puneet Mehta, CEO of Netomi, described several models being used for this advance work and said that Claude Fable 5.2 was among them.